# Comparing the `grep`, `read` and `web_fetch` configs in `anthropic_beta_agent`

The Anthropic Terraform provider, which is in public beta, includes a data source named `anthropic_beta_agent` that retrieves a Claude Managed Agents agent. Its read-only `tools` list contains `agent_toolset_20260401`, whose `configs` list describes individual tools. Three of those configs show how much the schema varies from tool to tool.

| Read-only attribute | Type | `grep` | `read` | `web_fetch` |
|---|---|---|---|---|
| `enabled` | Boolean | yes | yes | yes |
| `permission_policy` | Attributes | yes | yes | yes |
| `allowed_domains` | List of String | no | no | yes |
| `blocked_domains` | List of String | no | no | yes |
| `max_content_tokens` | Number | no | no | yes |
| `url_sources` | Attributes | no | no | yes |

The `grep` and `read` configs are the small ones. Each exposes only `enabled` and `permission_policy`, the permission policy for tool execution. The `web_fetch` config has those two and four more, for a total of six.

All three tools, and `glob` as well, give `permission_policy` the same shape. It holds three read-only attributes, `always_allow`, `always_ask` and `auto`, and the nested schema of each one lists no fields of its own.

Among the four extra attributes of `web_fetch`, `url_sources` is the nested one. It says which sources contribute URLs that the tool may fetch, and it is always in the object form. When nothing has been set, `url_sources` is null, and that null allows every source.

Because the provider is beta pre-release software, Anthropic warns that breaking changes may require updates to a configuration.